Marek maintains an MCP server that forwards repository activity to callback URLs. Feeling generous, he planned to give every subscriber a full day regardless of what they asked for, even clients that asked for twenty minutes.

The MCP Events Extension (SEP-3415, 2026-10-05) advises against this. A client suggests a webhook subscription lifetime with `ttlMs` on `events/subscribe`, and the server answers with `refreshBefore`, the granted expiry. The grant SHOULD be less than or equal to the suggestion. The client asked for what it can commit to refreshing, and a longer grant risks POSTing to an endpoint after the client is expected to be gone.

One exception is sanctioned. If a client suggests something impractically short, Marek's server MAY clamp it up to the server's minimum TTL (time to live), which protects it from refresh storms.